**I saved a new `.mcp.json` in my project root while Claude Code was open, and nothing showed up. Shouldn't it pick up the change live?**

Claude Code reads `.mcp.json` at startup, so the next step after saving is to start a new session in that project. The file defines the project's MCP (Model Context Protocol) servers, and Claude Code may ask you to approve them when the session begins. Approve them if it does. Then run:

```text
/mcp
```

The panel lists the servers with their status, and each one from your file should show as connected. A server showing an error instead needs troubleshooting, and `claude mcp list` in your shell also reports server status.